An office-furniture distributor's rollout plan copies one region list into two columns, one for its Claude chat replies and one for its new order-chasing agent. A reviewer asks whether the columns really match.

They don't. On Amazon Bedrock, the Messages API is available in 27 AWS regions, while Claude Managed Agents is available in 14:

- **Americas:** `us-east-1` (N. Virginia), `us-east-2` (Ohio), `us-west-2` (Oregon), `ca-central-1` (Canada Central), `sa-east-1` (São Paulo)
- **Europe:** `eu-central-1` (Frankfurt), `eu-north-1` (Stockholm), `eu-west-1` (Ireland), `eu-west-2` (London)
- **Asia Pacific:** `ap-northeast-1` (Tokyo), `ap-northeast-2` (Seoul), `ap-south-1` (Mumbai), `ap-southeast-1` (Singapore), `ap-southeast-2` (Sydney)

Regions such as `us-west-1` (N. California), `eu-west-3` (Paris) and `ap-southeast-4` (Melbourne) serve the Messages API but aren't on this list. The agent column must draw from these 14.